Keeping a secret out of the chat transcript shapes how credentials are collected when setting up an Anthropic MCP tunnel. Claude is instructed to request just the Domain. The user enters the secret personally, either in the deployment directory's `.env` file or by running `export TUNNEL_TOKEN='eyJ...'` in the shell from which Docker Compose is run. The secret in question is the tunnel token, which authenticates the outbound connection, and the rule comes from the mcp-tunnels plugin's `/create-docker-mcp-tunnel` command.